Three kinds of usage have no Slack channel attached even after grouping by channel: anything that happened outside Slack, some usage of Claude Tag (the Claude product in Slack) for which no channel was recorded, and anything recorded before channel attribution was enabled. Where a channel is known, its ID, for example `C0123ABCDEF`, is returned in `slack_channel_id`. The legacy Claude Enterprise endpoint `GET /v1/organizations/analytics/user_usage_report`, which requires the `read:analytics` scope, fills that field only for requests with `group_by[]=slack_channel_id`.